**Q: Someone picked a reply mode in Slack for our channel, and I can see it when I read the channel. That counts as a stored setting, so its Claude Tag record is safe from replacement, right?**

No. In the Claude Tag API (beta, Claude Enterprise organizations only), a reply mode that a person chose in Slack doesn't count as stored, even when a read returns it. The model that a code channel starts with doesn't count either.

Replacement can happen when someone sets a channel up again in claude.ai while read-only mode is off, and it changes the `slch_` ID. It needs two conditions together. The channel was set up with no settings, for example by Claude's first use, by adding Claude in Slack, or by a request with no settings. And since then, nobody has stored a setting on it or attached a Claude Tag Bundle.